An AWS account owner is tidying up old IAM roles and KMS keys. After relabeling a key record on the Claude API, he wants to see which key and role that record points to so that he leaves them alone.

The reply from the Claude API's Update External Key endpoint, `POST /v1/organizations/external_keys/{external_key_id}`, includes `provider_config`, which holds the KMS provider identity and auth coordinates. In the example response for an AWS key it reads:

```json
"provider_config": {
  "kms_arn": "arn:aws:kms:us-east-1:111122223333:key/abcd1234-5678-90ab-cdef-000011112222",
  "type": "aws",
  "region": "us-east-1",
  "role_arn": "arn:aws:iam::111122223333:role/anthropic-cmek"
}
```

Here `type` marks the provider as `"aws"`, `kms_arn` is the ARN of the KMS key, `region` gives the region, and `role_arn` names the role. He compares `kms_arn` and `role_arn` with his cleanup list. These provider fields are effectively immutable once any workspace references the config.